**Worked example: two answers that an LLM judge accepted**

The Claude Cookbook RAG guide (July 2, 2024) scores a retrieval augmented generation system by having an LLM judge compare every generated answer with a reference "correct answer". Claude 3.5 Sonnet served as that judge in the recorded run. Its output was XML: inside a `<content>` block came an `<explanation>`, followed by `<is_correct>` set to `true` or `false`. Two verdicts show that it weighed substance over wording.

**Case 1: upload limits.** The reference answer gave the file size limits of the time, 5MB for uploads through the Claude API and 10MB for uploads on claude.ai. The generated answer had the same numbers but laid them out as bullet points and added a minor detail about error messages. Neither the format nor the addition contradicted the reference, and the verdict read, in shortened form:

```xml
<content>
<explanation>The Generated Answer is correct. It provides the exact same file size limits as the Correct Answer - 5MB for API uploads and 10MB for claude.ai uploads. ...</explanation>
<is_correct>true</is_correct>
</content>
```

**Case 2: an embedding model.** Here the reference recommended `voyage-code-2` and reported Voyage AI's statements that the model offers 17% better performance than alternatives and achieves state-of-the-art results on general-purpose corpora. The generated answer named the model and the 17% figure but left out the point about general-purpose corpora. Claude 3.5 Sonnet called that a supplementary detail rather than a critical one and returned `true`.